**Q: I set both `api_key` in my Anthropic Terraform provider block and `ANTHROPIC_API_KEY` in my shell. Which one wins?**

The provider block wins. The Anthropic Terraform provider walks a fixed list and takes the first credential it finds:

1. `profile`, `api_key`, or `auth_token` set in the provider block
2. The `ANTHROPIC_API_KEY` environment variable
3. The `ANTHROPIC_AUTH_TOKEN` environment variable
4. The profile that `ANTHROPIC_PROFILE` names
5. The federation environment variables
6. The active profile

One consequence is easy to miss. If the block has no credential argument, a leftover `ANTHROPIC_API_KEY` outranks the auth token variable, `ANTHROPIC_PROFILE`, federation variables and your active profile. Setting `profile` in the block puts that choice at the top of the order.